# Handover note: you now own the certificates for our MCP tunnel

Before I move teams, here is what you need for the Claude Enterprise MCP tunnel that we run on three Docker Compose hosts.

**Who holds what.** Host A is the first host, meaning that we set it up first and it ran the setup component. Hosts B and C are added hosts. They use A's server certificate and certificate authority (CA). Don't run setup on B or C, and don't schedule renewal there.

**The recurring job.** Setup issued our certificate, so only A renews it, about every 60 days. B and C hold copies, and you refresh those copies. After every renewal, or after a new CA, finish B completely before you start on C:

1. Copy `data/tls.crt` and `data/tls.key` from A.
2. Give both files owner `65532` and mode `0600`, and delete any transfer copy.
3. Create both containers again.

Step 3 is easy to skip because the new files are already on disk. The proxy that is running doesn't see a file that `mv` or `install` replaced, so the new certificate isn't loaded until the containers are created again.

**The alerts.** Requests through the tunnel fail when a copy expires. A fresh certificate on A tells you nothing about B or C, which is why each host has an alert on its own certificate expiry date. Add one for any host that joins later.

**If we ever issue the certificate ourselves.** The routine changes in that case: the server certificate is renewed on each host.